Diego is building an agent that compiles lists of suppliers for a furniture workshop. Missing entries hurt him as much as wrong ones, and he wonders whether trimming search results with code helps on list-style research.

Anthropic's evaluation published February 17, 2026 speaks to this. It tested dynamic filtering, in which Claude writes and executes code to filter web search results before they reach the context window, on DeepsearchQA. That benchmark poses research queries with many correct answers, all to be found by web search, and reports an F1 score that balances precision and recall. With dynamic filtering, the F1 score rose from 52.6% to 59.4% for Claude Sonnet 4.6 and from 69.8% to 77.3% for Claude Opus 4.6. No other tools were enabled in the test. Both models improved on the kind of many-answer search that Diego's agent performs.